**Java: clear a Claude Tag Bundle's read-only repos and leave write access alone?**

Pass `List.of()` for `readOnlyRepositories` in Update Bundle Repositories and leave `repositories` out. A list that's left out doesn't change. In the JSON body, an empty list or `null` clears a list:

```json
{ "read_only_repositories": [] }
```

When clearing, send your client's empty list. That is `List.of()` in Java, `[]string{}` in Go, and `[]` otherwise. The CLI uses `--read-only-repository '[]'` for the read-only list and `--repository '[]'` for the write access list.

An empty list doesn't end the access that a removal leaves, such as write access from another Bundle or content a running session already copied. The Claude Tag API is in beta and open to Claude Enterprise organizations only.